**Picked a model over Remote Control, typed `claud-sonnet-5`, got "is not a recognized model id". How did Claude Code catch the typo?**

For a model picked from a device connected through Remote Control, Claude Code checks the string locally. It accepts a model alias, a model that Claude Code lists or that you configured, or an ID beginning with `claude-`. Everything else gets the error, and `claud-sonnet-5` fails because the missing "e" breaks the `claude-` prefix. The switch is refused without a request, and the session stays on its current model.

Versions before v2.1.260 didn't run this check on Remote Control picks. On those, the unrecognized string was applied and the failure came on the next request.